HIPAA configuration and MCP tunnels don't go together in claude.ai. An MCP tunnel is the Claude Enterprise feature that makes a private Model Context Protocol (MCP) server usable as a custom connector, and it isn't available to an organization on the HIPAA configuration. HIPAA is named as one example within a larger group: some compliance configurations rule out tunnels, so an organization that isn't on HIPAA can still be excluded by a different one. This restriction applies on top of the Enterprise plan requirement and the need to get access from Anthropic.